**Q: I keep going in circles and can't work out where to begin my project. What does the Goldilocks Test in Anthropic's Bio-Research plugin say about that, and what should I be aiming for?**

Going in circles matches what the test calls too few fixed parameters: 0–1 defining project choices, set very broadly. The Goldilocks Test belongs to the Parameter Fixation Strategy in the plugin's scientific-problem-selection skill. Its signs of too few are paralysis about where to start, a very generic statement ("Do impactful work in..."), avoiding commitment and decision fatigue. "Just right" means 1–2 well-chosen parameters. At that point you have creative constraints, you can articulate why this particular constraint matters, alternatives exist if one approach fails, and the constraint energizes you.